# Troubleshooting: Create Action URL on Google Cloud (Anthropic managed)

**Situation.** A request to the Claude API's Create Action URL endpoint, which makes a Verification Portal link for a user profile's end customer, was adapted from an `api.anthropic.com` script to Google Cloud (Anthropic managed) and does not return a link. Compare it with this reference command:

```bash
curl https://claude.googleapis.com/v1/projects/$ANTHROPIC_GOOGLE_CLOUD_PROJECT/locations/global/claudeOrganization/invoke/v1/user_profiles/$USER_PROFILE_ID/action_urls \
    -H 'Content-Type: application/json' \
    -H 'anthropic-version: 2026-10-21' \
    -H "Authorization: Bearer $(gcloud auth application-default print-access-token)" \
    -d '{
          "action": {
            "type": "enroll_end_user"
          }
        }'
```

**Check the address.** The host is `claude.googleapis.com`. Between the host and `/v1/user_profiles/` comes `/v1/projects/$ANTHROPIC_GOOGLE_CLOUD_PROJECT/locations/global/claudeOrganization/invoke`. Confirm that `ANTHROPIC_GOOGLE_CLOUD_PROJECT` is set and that no segment was dropped.

**Check the credential.** A leftover `Authorization: Bearer $ANTHROPIC_API_KEY` line is the form used for `api.anthropic.com`. The Google Cloud request instead places an access token from `gcloud auth application-default print-access-token` after `Bearer`.

**Check the other headers.** The reference command sends `Content-Type: application/json` and `anthropic-version: 2026-10-21`. It does not send `anthropic-workspace-id`. That header and `anthropic-version` are the endpoint's two optional string headers.

**Check the body.** The JSON needs no changes for Google Cloud. It contains an `action` object whose `type` is `"enroll_end_user"`. This is the `UserProfileEnrollEndUserAction`, which has the end-user represented by the profile enroll in a program.